**When should I write my own streaming tool loop?**

*I assumed per-token streaming with tools always means hand-writing the loop in Python. Is that so, and what do my tool definitions need?*

Not always, because the Anthropic Python SDK's beta tool runner supports streaming through `stream=True`. A manual loop, where you call `client.messages.stream(...)` and run the tools yourself, is for the case where you aren't using the runner and need per-token streaming with tools. In that loop, set `eager_input_streaming: True` on each user-defined tool so that its input streams as it is generated:

```python
tools = [{
    "name": "write_file",
    "description": "Write text to a file at the given path",
    "eager_input_streaming": True,
    "input_schema": {
        "type": "object",
        "properties": {
            "path": {"type": "string"},
            "contents": {"type": "string"},
        },
        "required": ["path", "contents"],
    },
}]
```